**Q: I need to cut the spend limit on one of our tiers today. Does that wait for the next period, or hit people right away?**

It takes effect right away. In Claude for government, you edit a self-managed seat tier (one your organization created) by going to **People > Tiers**, opening the tier, and using its **Edit** form. Changes to spend limits and to allowed models apply immediately to every user on the tier.

That matters most when you lower a limit. A user whose spending is already over the new amount is blocked on their very next request and stays blocked until the limit resets. Expect this for your heavier users if you cut the limit partway through a window.